Phished is a plugin for Claude Code that is listed in the Claude marketplace, where it carries the label "Anthropic verified." The plugin supplies the Phished MCP along with a set of scripts. Those scripts fall into three categories: reporting, simulation and risk detection. Its marketplace listing describes the contents as "Phished MCP plus reporting, simulation and risk-detection scripts for Claude Code."